`loop(task, evaluator_prompt, generator_prompt)` drives the Python evaluator-optimizer recipe in the Claude Cookbook (December 2024). It calls `generate` for a first attempt and then enters `while True`, where `evaluate` judges the current result. It returns `(result, chain_of_thought)`, the final answer plus a record of all attempts, only when `evaluation == "PASS"`. Any other verdict triggers a new generation. There is no maximum iteration count, so the function keeps running until the evaluator outputs PASS.

```python
while True:
    evaluation, feedback = evaluate(evaluator_prompt, result, task)
    if evaluation == "PASS":
        return result, chain_of_thought
```